**I'm new to Claude Tag automation. What do I send to make a bundle for our support team, and will it take effect in Slack right away?**

With the Claude Tag API (in beta, for Claude Enterprise organizations), send a `POST` to `/v1/organizations/claude_tag/bundles` with a `display_name`. A `description` and `instructions` for Claude are optional.

```bash
curl -X POST \
  "https://api.anthropic.com/v1/organizations/claude_tag/bundles" \
  -H "content-type: application/json" \
  -H "x-api-key: $ANTHROPIC_API_KEY" \
  -H "anthropic-version: 2026-10-21" \
  -H "anthropic-beta: experimental-claude-tag-2026-10-21" \
  -d '{
    "display_name": "Support tools",
    "description": "Billing and status lookups for the support team"
  }'
```

Nothing changes in Slack at this point. The new bundle is empty and applies nowhere. You still add what Claude needs, such as credentials and domains, and attach the bundle to a Slack channel.